**Q: I assume Claude Code's agents-md plugin can't hold up a session while it starts. Is that right?**

Yes. The agents-md mod, the built-in Claude Code plugin that loads `AGENTS.md` as project instructions, hooks `session.start` in every mode, but the hook passes the start straight through. It sends a telemetry usage row for the configured mode and never awaits that call, so the session's start never waits on the plugin.

The hook has one other job. The mod's option, `instructionFiles`, was first keyed `projectInstructions`, and a value may still be stored under that older key. The first start after the module loads logs how such a stored `projectInstructions` value is read.